**Q: TypeScript Agent SDK: is `{ behavior: "deny" }` enough to reject a tool call from `canUseTool`?**

It isn't. `PermissionResult` is the result type that the `canUseTool` permission callback returns, and its deny form has two required fields: `behavior: "deny"` and `message`, a string. The smallest valid denial looks like this:

```typescript
return { behavior: "deny", message: "The user declined this action" };
```

Three further fields are optional: `interrupt` (a boolean), `toolUseID` (a string) and `decisionClassification`, which takes `"user_temporary"`, `"user_permanent"`, `"user_reject"` or `"config"` (the last requires Agent SDK v0.3.336 or later). The allow form differs here, since it has no `message` or `interrupt` field and requires only `behavior: "allow"`.